**How a custom tool call moves through a Claude Managed Agents session**

Claude Managed Agents distinguishes tools by who executes them. A custom tool is one that your own application runs; Anthropic never executes it. When the agent wants to use such a tool, the session emits an `agent.custom_tool_use` event that carries the tool's inputs. Your client does the work and reports back with a `user.custom_tool_result` event. The session continues once every blocking call has been resolved. With async tools, the session can remain in the `running` state while calls are outstanding.

Between receiving the event and running the tool there is a permission check. The event has a field named `evaluated_permission`, and the client acts on its value:

- `allow`: run the tool and send the result.
- `ask`: send a `user.tool_confirmation` first, and run the tool only if you approved it.
- A denied call: do not run the tool, and do not send a result for it either.

The policy behind that check is configured on the tool itself. Each custom tool accepts a `permission_policy` field next to its `input_schema`, with one of three values: `always_allow`, `always_ask` or `auto`. A tool that omits the field gets `always_allow`.

Two deployments add a condition. On Amazon Bedrock, and on a self-hosted Claude Managed Agents server, at least one of the agent's custom tools needs an explicit `permission_policy`. If none of them has one, that agent's `agent.custom_tool_use` events arrive without any `evaluated_permission` for the client to read.